**Q: I assumed anything running outside the main thread escapes checkpointing. So neither subagents nor forked skills can be rewound, right?**

Half right. File checkpointing in the Claude Agent SDK, which tracks file changes so that you can restore them with `rewindFiles()` (TypeScript) or `rewind_files()` (Python), treats the two cases differently. Edits made by a subagent aren't tracked. Edits from a skill with `context: fork` are tracked, provided that the skill runs in the foreground. If your agent hands file changes to a subagent, don't count on a rewind to reverse them. If it runs a `context: fork` skill in the foreground, the skill's edits are within what checkpointing records.